One company maintains two sandbox images for its SQL-tuning agent. The first launches the worker with its own command, and the second runs `kubernetes/sandbox/worker.sh` from the release archive. An engineer asks whether both need the same startup line.

They don't. In a custom image for a self-hosted Claude Managed Agents server, two scripts run before the worker: `cma-with-egress` points the session's tools at the egress gateway if the server runs one, and `cma-with-repositories` clones the session's repositories. The first image puts both in front of the worker's command:

```bash
cma-with-egress cma-with-repositories ant beta:worker run ...
```

The second image skips that step, because `worker.sh` starts the worker this way itself. Both images still need the scripts installed and executable: `image-build/with-egress.sh` at `/usr/local/bin/cma-with-egress`, and `image-build/with-repositories.sh` at `/usr/local/bin/cma-with-repositories`.